The `channel-digest` command of the partner-built Slack plugin (GitHub repository anthropics/knowledge-work-plugins) has Claude call two tools, in order, for every channel that the user names. First, `slack_search_channels` finds the channel ID. Then `slack_read_channel` reads the channel's recent messages. For the read, the command says to "use a limit of 50 messages per channel to keep things manageable."